**Worked example: finding the endpoints for a campaign and its contact list**

Suppose a developer using the Zoom plugin from anthropics/knowledge-work-plugins needs Zoom Contact Center API calls for four jobs: creating a campaign contact list, adding a contact to it, creating an outbound campaign and changing that campaign's status. The Contact Center reference in the plugin's rest-api skill supplies a method and path for each.

```
POST  https://api.zoom.us/v2/contact_center/outbound_campaign/contact_lists
POST  https://api.zoom.us/v2/contact_center/outbound_campaign/contact_lists/{contactListId}/contacts
POST  https://api.zoom.us/v2/contact_center/outbound_campaign/campaigns
PATCH https://api.zoom.us/v2/contact_center/outbound_campaign/campaigns/{campaignId}/status
```

The first line is `createCampaignContactList`. On the same path, GET runs `listCampaignContactLists` and PATCH runs `Batchupdatecampaigncontactlists`. To read, edit or remove one list, the developer sends GET, PATCH or DELETE to `/contact_center/outbound_campaign/contact_lists/{contactListId}`.

Line two is `createCampaignContactListContact`. Switching the method to GET gives `listCampaignContactListContacts`, and PATCH gives `Updateabatchofcontactsonacampaigncontactlist`, which updates a batch of contacts. Appending `/{contactId}` narrows the request to one contact, which GET retrieves, PATCH updates and DELETE removes.

The third request is `createOutboundCampaign`, and a GET on that path (`listOutboundCampaigns`) returns the list of campaigns. Later work on one campaign goes to `/contact_center/outbound_campaign/campaigns/{campaignId}` through `getOutboundCampaign` (GET), `updateOutboundCampaign` (PATCH) or `deleteOutboundCampaign` (DELETE).

Finally, the status change uses the dedicated operation `Updateanoutboundcampaignstatus`, reached by PATCH on the `/status` sub-path.

The reference is meant for endpoint discovery and inventory. Orchestration patterns live in the skill's `../examples/` folder, which is not the canonical source of path names.